A junior engineer looks for notes on the company's Kubernetes setup and worries that colleagues wrote about it under shorthand names she would not think to type. The search-strategy skill in Anthropic's enterprise-search plugin addresses this when it builds sub-queries for each source: it tells Claude to generate multiple query variants when the topic might be referred to differently. A variant is another wording of the same topic, run as its own query.

The skill's example uses exactly her subject:

```
User: "Kubernetes setup"
Queries: "Kubernetes", "k8s", "cluster", "container orchestration"
```

One request becomes four queries: the full name, the abbreviation "k8s", the word "cluster" and the phrase "container orchestration". The instruction is conditional, applying when a topic might go by other names.